Organization Admin is the role you need in the Anthropic organization that will offer Enterprise Frontier Safeguards (EFS, beta) to end customers on Claude models on Google Cloud (Google managed). The organization itself has to meet conditions too. It must be on the Claude Console at platform.claude.com, it must have been created as a company, and it must not have been created through Google Cloud Marketplace.